**Four misconceptions about structuring Agent Skills**

Each belief below concerns `SKILL.md`, the main instruction file of an Agent Skill, and the files it links.

**"Advanced material belongs in `SKILL.md` so Claude never misses it."** The conditional details pattern keeps only the basics there and links the rest. Anthropic's DOCX example directs new documents to docx-js with a link to `DOCX-JS.md`, handles simple edits by modifying the XML directly, and links `REDLINING.md` for tracked changes and `OOXML.md` for OOXML details. Claude opens those last two only when the user needs them.

**"More layers of links mean better organization."** A route from `SKILL.md` through `advanced.md` to the real content in `details.md` is nested too deeply. Keep basic usage in `SKILL.md` and link `advanced.md`, `reference.md` and `examples.md` from it directly.

**"Once content is split by domain, `SKILL.md` has no job left."** It becomes the overview and navigation. In Anthropic's BigQuery example, an "Available datasets" list links the reference file for each domain, and a "Quick search" section supplies commands for finding specific metrics:

```bash
grep -i "revenue" reference/finance.md
grep -i "api usage" reference/product.md
```

**"Checklists are for scripts."** A checklist that Claude copies and ticks off works for any complex, multistep process. Anthropic's research synthesis workflow has no code. Claude reviews each file in `sources/`, spots repeated themes along with agreements and disagreements, verifies that major claims appear in the material, summarizes by theme (main claim, supporting evidence, conflicting viewpoints if any), and checks the citations.